Three goals explain where a Claude eval records its failed attempts: the `(case, rep)` slot for that case and repetition should stay open, an interrupted run should be able to resume, and plumbing trouble should not be scored against the model. All three are met by keeping such attempts out of `results.jsonl`. An attempt lost to a timeout, a harness/serving error or a served-model mismatch is instead logged under that failure class in the `errors.jsonl` sidecar.